**Which Google API returned the 403?**

The quickest way to sort a Google 403 on a Claude Tag federated connection is to see which API sent it, provided the error body is Google's own. An insufficient OAuth scope is the explanation when the API requires a scope of its own, as Gmail, Google Drive, and Google Calendar do. Scope can be ruled out, leaving the IAM permission and any VPC Service Controls perimeter to inspect, when the responder is a Google Cloud API such as Cloud Storage.